An agent choosing among its Agent Skills compares the user's request with each skill's short summary. Since the request is the thing being matched, a summary that explains how the skill works internally is aimed at the wrong target, and one that names the outcome the user wants is aimed at the right one. For this reason the `description` field in `SKILL.md` should be written around user intent, not around implementation.